# Post-Incident Review: A Research Agent Whose Prompt Was a Filename

**What happened.** A Claude Managed Agents agent was created with the Anthropic CLI (`ant`) by running `ant beta:agents create` with `--system "@./prompts/researcher.txt"`. The system prompt that reached the Claude API was the path string itself, not the contents of the file.

**Cause.** `ant` has `@file` references: a string that begins with `@` is replaced by the contents of the file it names. The substitution applies in two places, a body sent on stdin and a structured flag value, and the reference is written in quotes. Plain scalar flags are not dependable for it. `--system` on `beta:agents` and `--content` on `beta:memory-stores:memories` both send the value as typed.

**Fix.** The field moved into a stdin body, which `ant` merges with the remaining flags:

```sh
ant beta:agents create --name "Researcher" --model '{id: claude-sonnet-5-6}' <<'YAML'
system: "@./prompts/researcher.txt"
YAML
```

**Related risks found during the review.**

1. One script overrode the prompt per session by setting `agent.system` in the stdin body of `ant beta:sessions create`. A stdin body cannot load a file into some nullable strings inside an object, and this is one of them, so the path went out as text there too. The whole agent object now travels as a flag, with the agent's ID filled in:

   ```sh
   --agent '{type: agent_with_overrides, id: ..., system: "@./prompt.txt"}'
   ```

2. Another stdin body held a string that was meant to start with a real `@` character, which `ant` treats as a file name. In a stdin body or a structured flag value, such a string is written with `\@`, either unquoted or inside single quotes.